**Exact wording to require an advisor call before the first file change?**

*Need the text. Is it different for Haiku and Opus?*

It is identical. Anthropic's two call-increasing system prompt blocks for the Claude API's advisor tool (beta), the coding block for a Claude Haiku 4.5 executor and the checkpoint block for an Opus executor, both end with:

```text
Hard rule: your first write_file, edit_file, or state-changing bash call on a task must be preceded by an advisor call in the same or an earlier turn. Read-only orientation commands (ls, cat, grep, find) are not state-changing. This is a checkpoint, not a difficulty judgment. It applies to one-line edits too.
```

The executor is the model doing the task, and the advisor is the stronger model that it consults. Neither block suits every workload: the Haiku one is for predominantly coding or write-task work, and the Opus one is only for observed under-calling.